**What splitting a task across model calls costs**

An engineering manager at a logistics startup, Tomás, gets a proposal from a developer: replace a single model call with several calls so that shipment summaries come out better. Before approving it, he wants to know what the team gives up in return.

Anthropic's Claude Cookbook notebook "Basic workflows" (December 19, 2024) names the exchange for its three multi-LLM workflows. Prompt chaining runs subtasks one after another, parallelization runs independent subtasks concurrently, and routing picks a specialized path for each input. These patterns trade cost or latency for potentially improved task performance.

The word "potentially" matters for Tomás's decision. The workflow is paid for in cost or waiting time, while better results are possible rather than promised. The notebook's Python functions are samples for learning the concepts, not production code.